**Bedrock and agent memory: what's special, in two points?**

The header and the access path.

1. **Header.** Memory store requests on Amazon Bedrock carry `managed-agents-2026-04-01`. The value `agent-memory-2026-07-22` belongs to the Claude API, Claude Platform on AWS, and Claude Models on Google Cloud (Anthropic managed), and you should not send it to Bedrock.
2. **Access path.** A Managed Agents agent on Amazon Bedrock reaches its memory store through memory tools that the service itself runs. It doesn't go through a directory mounted in the sandbox.

A memory store is persistent storage that lets an agent bring things like user preferences or project conventions into later sessions. On Amazon Bedrock the feature is in beta for all models, and AWS's documentation covers the setup.